A maintainer of a mail server has a file-format handler that ships switched on, that nothing in a stock setup calls, and that has no setting to turn it off. She wants to know what the right fix looks like.

The configuration gating axis in the Claude Security plugin's Default Attack Surface Reduction stage describes it. The axis runs from reachable in the default configuration, to reachable only behind an explicit opt-in, to compiled out. Reachability must track explicit configuration intent in both directions. Code that is not explicitly enabled must not be reachable, and the enablement check must run before any parsing of attacker input. Code that the shipped default turns on, but that default functionality does not use, should move behind an explicit opt-in.

Her handler is the second case. Since the component has no option to gate it, adding one that defaults to off is part of the fix.